**We reconcile spend per session. Where do advisor tokens show up, and will a session budget stop counting them since it's a separate model?**

They count. Take a Claude Managed Agents (beta) agent on `claude-sonnet-5` whose advisor, the model its primary thread consults for guidance, is `claude-opus-5-6`. Every consultation is billed at the rates of the advisor model, Claude Opus 5.6 in this case. The tokens are recorded in two places: the usage of the advisor thread and the usage totals of the session. Since the totals already include them, adding advisor-thread usage on top would double count. Consultations also draw down a session budget, valued at the advisor model's list price. A budget's amount is expressed in cents, so "500" means $5. Amazon Bedrock doesn't offer advisor models.